`Could not find merge-base with main` is an error that Claude Code shows when an ultrareview can't start. Both `/code-review ultra` and the `claude ultrareview` subcommand review the diff between your branch and a base branch, and that diff needs a commit common to both. If `git merge-base` finds no such commit, Claude Code refuses the review before the cloud session starts. One case is exempt: on a clone that Claude Code can verify is complete, with at least one branch, it falls back to reviewing every tracked file.